**I'm nervous about an AI hitting reply-all on my behalf or looping in the wrong person. How does Claude for Outlook deal with that?**

Nothing leaves your mailbox until you send it. Claude for Outlook writes replies, reply-alls, and forwards into Outlook's native compose pane and leaves them unsent, and the add-in does not request the `Mail.Send` permission.

Recipients get specific attention too. Claude picks between reply and reply-all deliberately, and it warns you before adding anyone who was not already on the thread. You can also state the type yourself, as in "Reply-all thanking everyone and confirming Thursday works" or "Forward this to Dana with a two-line summary."